**`stop_details.resumption.token`: where it goes next**

`stop_details.resumption.token` is the string that a refused Claude API response provides when the request enables Resumable Messages (beta header `resumption-2026-10-08`) and another model can take over. It arrives in this shape:

```json
"resumption": { "type": "available_on_other_model", "token": "Er0BCkYIBxgC..." }
```

The client copies that value into `resumption.token` on the retry request. The retry has to be sent within 5 minutes.